Extended, a column in the bid comparison of the Claude for Manufacturing supplier-quote-request skill, is the unit price multiplied by the break quantity, and it is computed. A bid that has no unit price at that quantity break reads "not quoted per unit", with its `as_quoted` value, the supplier's own wording, beside it. Where a lot price is shown divided, it is labelled "derived from a lot price, not quoted" and is left out of the ranking.